Ralph Loop, a Claude Code plugin that runs Claude in a loop on one repeated prompt, comes with a list of poor fits in its help command. Ralph is not good for tasks requiring human judgment or design decisions, for one-shot operations, for tasks with unclear success criteria, or for debugging production issues. For production issues, the help command says to use targeted debugging instead.